A technical writer named Tomás keeps one Claude Code session open all day. A colleague says the style-guide plugin was fixed that morning, and the newer version is already on Tomás's disk, yet the plugin behaves as it did before. He is about to quit and lose his place.

Quitting is unnecessary. Claude Code's plugin auto-update changes the files on disk, while a running session keeps the plugin set it loaded at startup or at the last reload. To bring the fetched versions into the current session, Tomás runs:

```
/reload-plugins
```

If he does nothing, the new versions load by the next time he starts Claude Code. One exception applies to a copied plugin that updates mid-session: the reload moves its hooks, MCP servers, and LSP servers to the new version's path, but its monitors need a session restart.